`/math-proof:solo` is the Claude Code command for the solo skill of Anthropic's math-proof plugin. Its usage is:

```
/math-proof:solo <problem statement, or the path of a file holding it>
```

An optional `DIR=run-directory` token may come first to set the run directory, and the path is quoted if it contains spaces. Without that token, the run directory defaults to `./math-proof-solo` under the current directory.